A cloud engineer reviewing a junior colleague's configuration has a worry. If someone gets a setting wrong in the company's desktop AI app, could employees' requests end up routed somewhere other than Claude?

Claude Desktop on AWS, Google Cloud, and Microsoft Foundry has a safeguard for this case, called a model guard. Anthropic's June 22, 2026 announcement says the model guard keeps routing on Claude even if a setting is misconfigured, and that this holds in GovCloud as well.

The guard sits alongside checks she can run ahead of time. Before rollout, an admin can test every connector, confirm which Claude models the provider serves, and verify the connection. Those checks show whether the setup works before anyone sees it, while the model guard covers a misconfigured setting.